**My setup shows two tabs side by side, so both are "active" in a sense. Can I flag both and leave out the hidden ones?**

No on both counts. A `browser_state` block, the tab report in the Claude API's browser use tool (`browser_toolset_20260801`), needs exactly one entry with `"active": true` whenever `tabs` has anything in it. Pick one; the remaining entries can simply omit `active`. The array is also a complete inventory of every tab open after the call, not a list of changes, so hidden and unchanged tabs belong in it as well. The only report without an active entry is an empty `tabs` array, which is allowed when no tabs are open.